**A TRES Finance setting change that wipes and recomputes cost basis**

An asset's existing cost basis records are deleted, and a recalculation starts by itself, when full inventory saving is toggled in TRES Finance. Full inventory saving keeps the complete queue of lots visible instead of letting TRES trim old ones. This warning comes from the tres-cost-basis skill of the TRES Finance plugin for Claude Code, and the call it applies to is `setFullCostBasisInventoryConfiguration`:

```graphql
mutation SetFullCostBasisInventoryConfiguration(
  $subTransactionId: ID,
  $enableFullInventory: Boolean
) {
  setFullCostBasisInventoryConfiguration(
    subTransactionId: $subTransactionId,
    enableFullInventory: $enableFullInventory
  ) {
    success
  }
}
```